`inputRequests` and `requestState`, the fields a Model Context Protocol (MCP) server returns in an `InputRequiredResult` when it needs more input, have a narrow scope under proposal SEP-2322, Multi Round-Trip Requests (created 2026-02-03). They affect only the client's next retry of the original request. They are not used for any other request that the client may be sending in parallel, whether that is a tool list or even another tool call.